**When a scenario's one-line read doesn't match your judgment**

You may click a budget-loss scenario that Claude drew in chat and find that its one-sentence summary puts the pain somewhere you wouldn't. Describe to Claude what you are seeing, and the redraw moves nearer to something you would actually present. The first drawing spreads the loss evenly in proportion across categories, while you know where there is slack and where costs are mostly fixed. Treat that initial proportional cut as a place to begin, not as Claude's advice on what to cut.